A freelance developer who watches her usage closely is thinking of letting her Claude Code sessions keep each other informed. She has two questions: do those notes count against her usage, and can the other session answer?

Cross-session messaging is the Claude Code feature in question. Once a message is delivered to the receiving session, it counts toward usage like a prompt she types herself, so frequent updates between sessions add up as typed prompts would.

The receiving Claude can usually answer by calling `SendMessage`, the same tool that carried the original message. There are exceptions: certain cases that involve replies from other machines and cloud sessions, and setups where messages are refused or the `SendMessage` tool has been removed. She should not count on a reply in those cases.